**Due-Diligence Questionnaires in Anthropic's "The AI investment firm"**

Anthropic's guide "The AI investment firm" includes a back-office chapter on investor relations. It describes investor relations and fundraising teams working with Claude on four kinds of task: drafting due-diligence questionnaires, drafting investor letters, preparing for meetings, and producing materials. The first use case it lists is drafting questionnaires from a governed answer bank.

In the workflow the guide describes, Claude drafts each answer to a due-diligence questionnaire or a request for proposal. The draft goes into the template of the allocator, the investing party that sent the questions. Claude draws on the firm's approved language and its prior responses, and it cites a source for every answer it writes. When a question has no approved answer, Claude sends it to the firm's subject-matter experts.

Questions about how the firm governs its own use of AI receive no special treatment. According to the guide, Claude handles them the same way as any other due-diligence question. An answer is drafted from approved, cited language where that exists, and the question goes to a subject-matter expert where it does not.

Anthropic states the outcome for investor relations in two parts. Questionnaires and data requests go out sooner, in language that is consistent and sourced. Teams also produce their decks and factsheets in-house.